**A tool result was delivered, but the agent stays paused**

An application can hand a tool's output back to a Claude Managed Agents session, see it accepted, and still find that no model request follows. This is the expected behavior when the session, in the Managed Agents beta, sits at its budget (its optional cap on spend at public list rates). The output is stored, and the session remains paused at the cap until the budget is changed or removed. Events of this kind, which settle in-progress work, include `user.tool_result` and `user.custom_tool_result`.